**Q: I lead an engineering team that adopted Claude Code. Spend per person is useful, but I'd also like some sense of how productive people are with it. Does Anthropic have an API for that?**

The Claude Code Analytics API covers this. It provides productivity metrics for each user together with per-user estimated costs.

Note the word "estimated" when you pass those cost figures along. There is a second route to per-user Claude Code cost: the cost endpoint of the Usage and Cost Analytics API (beta), called with `products[]=claude_code&group_by[]=actor`. If the question is how each person is using Claude Code and roughly what that costs, start with the Claude Code Analytics API.